# Worked example: transcribing a recording archive with Zoom Scribe

A team has several hundred stored recordings and can wait for the transcripts. This walkthrough applies the Scribe skill of the partner-built Zoom plugin in anthropics/knowledge-work-plugins.

**Choosing the mode.** The skill recommends batch mode when many files must be processed, when transcripts can arrive later, or when storage-centric workflows fit better than direct upload. All three describe this archive.

**Creating the token.** Scribe accepts a Build-platform JWT (JSON Web Token) as a bearer token, signed with `HS256`, with the Build-platform credential identifier used by the Scribe API as issuer and an expiration of one hour or less. The team uses the skill's Node function, which relies on `jsrsasign`:

```js
import { KJUR } from 'jsrsasign';

export function generateJWT(apiKey, apiSecret) {
  const iat = Math.round(Date.now() / 1000) - 30;
  const exp = iat + 60 * 60;
  return KJUR.jws.JWS.sign(
    'HS256',
    JSON.stringify({ alg: 'HS256', typ: 'JWT' }),
    JSON.stringify({ iss: apiKey, iat, exp }),
    apiSecret,
  );
}
```

The function dates `iat` 30 seconds before the current Unix time and adds `60 * 60` seconds to get `exp`.

**Submitting the job.** The `POST /jobs` request must contain `input`, `output` and `config`. The team selects one of the three input modes, `SINGLE`, `PREFIX` or `MANIFEST`. For storage, the provider currently surfaced in the OpenAPI is `S3`.

**Collecting results.** Batch results are asynchronous. The team opts for the webhook callback by setting both `notifications.webhook_url` and `notifications.secret`. Since that callback is optional, checking job status is the alternative.